The Zoom plugin's `skills/meeting-sdk/references/android.md` file tells anyone troubleshooting the Zoom Meeting SDK on Android to gather two things: logs and the specific error code. It gives a reason in parentheses, stating that "many issues are version or parameter mismatches". The Zoom plugin is a Claude plugin for planning, building and debugging Zoom integrations, kept in the anthropics/knowledge-work-plugins repository on GitHub.